# Archiving an environment in the Claude API

The Claude API has a beta resource called an environment, which is what a new session is created from. When a team no longer wants an environment used that way, it can retire it with the Archive Environment endpoint:

```
POST /v1/environments/{environment_id}/archive
```

The effect of the call is specific: once an environment is archived, it cannot be used to create new sessions.

## What the request identifies

Only one value tells the endpoint what to act on. It is the path parameter `environment_id`, a string such as `env_011CZkZ9X2dpNyB7HsEFoRfW`. The reference curl calls for this endpoint carry no request body, so the ID in the URL is the whole instruction.

## What comes back

A successful call returns a `BetaEnvironment` object. This is the unified Environment resource, meaning that the same object type represents cloud environments and self-hosted environments.

Anthropic's sample 200 response contains ten top-level fields:

| Field | Value in the sample |
|---|---|
| `id` | `"env_011CZkZ9X2dpNyB7HsEFoRfW"` |
| `archived_at` | `null` |
| `config` | an object with `"type": "cloud"` |
| `created_at` | `"2026-03-15T10:00:00Z"` |
| `description` | `"Python environment with data-analysis packages."` |
| `metadata` | `{}` |
| `name` | `"python-data-analysis"` |
| `type` | `"environment"` |
| `updated_at` | `"2026-03-15T10:00:00Z"` |
| `scope` | `"organization"` |

The top-level `type` and the `type` inside `config` are separate fields. The first labels the object as an `"environment"`, and the second reads `"cloud"` for this sample's configuration.